**`incomplete` and `error` in Claude Approvals conditions**

`incomplete` and `error` are the two values that a rule's condition normally reads when a Claude Approvals classifier run ends with no answer. `incomplete` means that the run ended by itself without a usable answer, for example on reaching its time or cost limit. `error` means that the run failed to start, was broken off, or ran longer than the check waits. Claude Approvals is in public beta for organizations on Team and Enterprise plans.